**Automatic injection scanning and workflows with no human present**

A browsing workflow that has no person in the loop may be a poor fit for a safeguard that makes the model check where an instruction came from. Anthropic allows an opt-out for such cases, arranged by getting in touch with support at support.claude.com. The safeguard in question is the set of prompt injection classifiers used with the Claude API's browser use tool, `browser_toolset_20260801`. Leaving them on doesn't replace measures like a sandboxed browser, a domain allowlist and human confirmation of consequential actions.